A 400 error is what Claude Managed Agents on Amazon Bedrock (beta) returns for a `user.define_outcome` event, because outcomes are unsupported on that platform; when details are present, `error.details.error_code` is `feature_unsupported_on_platform`. The stream's event types nevertheless include the outcome evaluation spans. Four verdicts end evaluation (`satisfied`, `max_iterations_reached`, `failed`, `interrupted`) and `needs_revision` leads to a further cycle; the verdict and aggregate token usage arrive in `span.outcome_evaluation_end`. A heartbeat that tells active evaluation apart from a stall is `BetaManagedAgentsSpanOutcomeEvaluationOngoingEvent`, and a cycle's beginning is `span.outcome_evaluation_start`.